**Which jobs does Claude perform inside Inscribe's AI Risk Agents?**

Anthropic's case study on Inscribe describes three risk management tasks. In fraud detection, Claude analyzes patterns and anomalies in application data and flags potential fraud. For document verification, it authenticates financial documents, which cuts the time spent on manual review. The third task is risk analysis, where Claude summarizes complex financial data and provides nuanced risk assessments so that decisions can be made faster. Inscribe offers these AI Risk Agents to banks and fintechs to automate key parts of their risk management processes.